To pull a plugin version's archive in a Claude Enterprise organization, the key needs one of three read scopes. With an Admin API key, `read:plugins` or `read:org_audit` is enough. With a Compliance Access Key, the scope is `read:compliance_org_data`, and it stops being accepted whenever the Compliance API is not enabled. These are the credentials for `GET /v1/organizations/plugins/{plugin_id}/versions/{version}/content`, which Anthropic's Plugins API calls Download Plugin Version Archive.